**Q: I read our Bedrock agent with Terraform and `model.inference_geo` is unset. Which region does inference happen in, then?**

The workspace setting decides. In the Anthropic Terraform provider's `anthropic_beta_bedrock_agent` data source, `model.inference_geo` is a String giving the geographic region for model inference. When the Managed Agents agent has no value there, requests fall through to the workspace's default_inference_geo. To learn which region applies to an agent with the field unset, look at that workspace default, since the agent's own configuration does not name one.